A billing clerk at a small orthopedic practice spends part of each afternoon turning clinicians' notes into standard codes before claims go out. Some entries need a code for the patient's condition, and others need one for what was done in surgery. She already works with Claude and wonders whether it can reach both kinds of code.

ICD-10 Codes, a plugin listed in the Claude marketplace, covers both. Its ICD-10 Codes Connector gives Claude access to two complete code sets: ICD-10-CM, which holds diagnosis codes, and ICD-10-PCS, which holds procedure codes. The stated purpose is medical classification and billing, which matches her work. To set it up, she opens the listing at claude.com/marketplace/plugins/icd-10-codes and selects "Add to Claude".